Three engineers on a project-management team have each added their own style of message between the two halves of their Zoom App, and the tech lead can no longer tell which side expects what. She wants one shape for everything.

The zoom-apps-sdk skill of the Zoom plugin, in Anthropic's knowledge-work-plugins repository, recommends defining a consistent message format between Zoom App instances. Its example has three parts: a `MessageType` constant object, a `send` helper that adds a timestamp, and a single `onMessage` handler that uses a `switch` on the type.

```javascript
const MessageType = {
  REQUEST_SETTINGS: 'request-settings',
  SETTINGS: 'settings',
  STATE_UPDATE: 'state-update',
  ACTION: 'action'
};

async function send(type, data = {}) {
  await zoomSdk.postMessage({
    payload: JSON.stringify({ type, data, timestamp: Date.now() })
  });
}

zoomSdk.addEventListener('onMessage', (event) => {
  const { type, data } = JSON.parse(event.payload);

  switch (type) {
    case MessageType.REQUEST_SETTINGS:
      send(MessageType.SETTINGS, currentSettings);
      break;
    case MessageType.STATE_UPDATE:
      applyState(data);
      break;
    case MessageType.ACTION:
      handleAction(data);
      break;
  }
});
```

Every message sent through `send` carries `type`, `data` and `timestamp`.